**I'm new to e-commerce and saw a Shopify webinar about "peak." Why does Black Friday matter so much to Shopify, and was anything different this time?**

The claude.com listing for "Engineers, agents, and Black Friday: what Shopify learned at peak," a webinar dated December 3, 2026, makes both points. On scale, it says that every Black Friday millions of merchants run their biggest weekend on Shopify, and that weekend is the peak in the title. On what is new, it says: "This year, AI agents shop alongside their customers." The customers meant there are the merchants' customers. These shopping agents are distinct from the agents that Shopify's engineers used in preparation, which review deploys and suggest load tests.